**Browsing tasks are metered like Cowork work**

Multi-step tasks carried out in the browser use tokens the way agentic Claude Cowork tasks do, not the way a short chat does. The reason is that on Claude Enterprise the side panel of Claude in Chrome is itself a Cowork session. An admin looking for the controls for this browser surface finds them with the Cowork settings, at Organization settings > Cowork.